**Where does `max_retries` go in Ruby? I've seen it on the client and also tucked inside a hash on a single call.**

Both places are valid in the Anthropic Ruby SDK, and they differ in reach. On `Anthropic::Client.new`, it sets the default for all requests. Inside `request_options`, it configures one request, on a method such as `anthropic.messages.create`. Left unset, the value is 2, and 0 disables retries.

```ruby
# All Claude API requests from this client
anthropic = Anthropic::Client.new(max_retries: 0)

# This request only
anthropic.messages.create(
  max_tokens: 1024,
  messages: [{role: "user", content: "Summarize the rules of chess"}],
  model: :"claude-opus-5-6",
  request_options: {max_retries: 5}
)
```

For the per-request form, keep the option nested under `request_options` as shown.